Augmenting the data and AI capabilities of other mission-driven investors is the mission of one program at the community lender Pacific Community Ventures. Peer community development financial institutions (CDFIs) are its focus, but organizations doing similar, mission-aligned work can also be taken on, according to Chief Data Officer Sachi Shenoy in June 2026. Shenoy oversees the program, which is called the Radiant Data Hub.